Before building a workaround in Claude Code, it helps to check whether a command already does the job. The command menu is the place to look, and a single key opens it: `/`. On an empty prompt, the menu covers all commands in your setup, from built-in ones like `/help` to custom, plugin, and MCP-provided (Model Context Protocol) entries. Expect a few commands to differ by platform and plan. For keyboard shortcuts specific to your terminal or IDE, use `?`.